**Q: I need an enum for roles in the Compliance API's member list. What are all the possible values?**

The `organization_role` field returned by the Claude Compliance API's List organization users endpoint (`GET /v1/compliance/organizations/{org_uuid}/users`) takes one of 11 string values:

- `admin`
- `billing`
- `claude_code_user`
- `developer`
- `managed`
- `membership_admin`
- `owner`
- `parent_org_admin`
- `parent_org_owner`
- `primary_owner`
- `user`

Each member object in the `data` array carries one of these. They describe the user's built-in role within the organization, which is separate from any custom RBAC (role-based access control) roles that may also be assigned. Note that `owner`, `primary_owner` and `parent_org_owner` are three different values, as are `admin`, `membership_admin` and `parent_org_admin`.